**Q: My sync job for Compliance API local session transcripts saves the `next_page` cursor. To retry a `not_yet_available` turn, can I replay the saved cursor and match on message `id`?**

Both halves of that plan can fail. A `not_yet_available` placeholder (a recent turn whose content storage did not return) should be rechecked by reading the session again from its first page, so call GET `/v1/compliance/apps/sessions/local/{local_session_id}/messages` without `page` and follow `next_page`. A page cursor you already hold may not return that turn again. Matching on `id` is also unreliable, because when the content arrives its messages can have different `id`s from the placeholder. The content is not guaranteed to arrive either; the fresh read may show a different `reason`.